Drafting a unanimous written consent that matches earlier precedent, tracking its signatories, and flagging a scope warning when the action is a major one-off are all handled in Anthropic's Corporate Counsel Plugin by written-consent (`/corporate-legal:written-consent`), which searches a consents repository for precedent. Draft minutes in house format, produced from calendar-detected meetings, come from a companion skill, board-minutes. These two skills make up the plugin's Board & Secretary module.